**Next-step hints that thin out during a long run**

Jonas built a kiosk demo in which an agent works through many turns while visitors watch, and a bar at the bottom proposes what to type next. After an update, the bar refreshed normally at first and then only now and again.

The hints come from `promptSuggestions` in the Claude Agent SDK for TypeScript. Version 0.3.349 changed it to send fewer suggestions after 8 turns in a row with no action by the user. At a kiosk where people mostly watch, that count is reached quickly.

To get a suggestion after each turn, Jonas sets an environment variable:

```
CLAUDE_CODE_ENABLE_PROMPT_SUGGESTION=true
```

His other app, where people act every turn or two, does not reach 8 idle turns in a row, so he leaves the variable unset there.